Mid-conversation system messages were listed on July 15, 2026 as available on three models: Claude Fable 5, Claude Mythos 5, and Claude Opus 4.8. The platforms named were the Claude API, Claude in Amazon Bedrock, and Claude Models on Google Cloud (Google managed). Using the feature requires no beta header. That July 15 listing corrected earlier statements of availability.